A materials planner has two part lists that should agree but barely match, and she wonders how much cleanup to apply and in what order. The `data-consolidate` skill of the Claude for Manufacturing plugin uses a normalization ladder: five transformations, called rungs, applied in sequence to make identifiers comparable.

1. Trim leading and trailing whitespace, since manual exports constantly carry trailing spaces.
2. Normalize case, folding to a single case for comparison only.
3. Normalize punctuation.
4. Restore lost leading zeros.
5. Strip the revision suffix.

The order matters because each rung is more aggressive than the one before it. The skill's join-keys reference says that stopping early is safer than going further than needed, so if trimming and case folding reconcile her lists, the later rungs are not required.